**Q: I saw something called Claude Security in the Claude plugin marketplace. What is it, and is it finished?**

Claude Security in the marketplace is a plugin for Claude Code that does vulnerability scanning and patch generation. It relies on researcher agents to look for vulnerabilities and on adversarial validation to check the work. Anthropic describes the plugin as the vulnerability detection and patching capabilities behind Claude Security, packaged so that they run from Claude Code. As for whether it is finished, the plugin is in beta. Its two jobs are finding security flaws in a repository and producing patches for the findings that have been confirmed.